Failing the automated security scan isn't always final for a custom Skill in claude.ai or Claude Cowork. In a Claude Enterprise organization with Skill content scanning enabled, some of the Skills blocked by a failed scan can still be allowed. Two kinds of people can do it: an organization owner, or a member holding a custom role that can manage **Libraries**.